A prefilled response is one whose first lines the developer wrote in the `Assistant` turn, using the format they want back. Anthropic describes this trick as bypassing Claude's friendly preamble and enforcing the developer's structure. For an XML report, the prefill could be:

```xml
<report>
    <summary>
        <metric name=
```

The technique works only where it is supported, which excludes Claude 4.6 and later models and Claude Mythos Preview.